**Q: Backdrop is marked "Verified" in the Claude marketplace. I take that to mean Anthropic has confirmed who the developer is. Correct?**

Yes. The Backdrop plugin, made by BasaltLabs, shows "Verified" as its developer tier in the Claude marketplace. The marketplace explains the label this way: "Verified plugins come from developers whose identity Anthropic has verified." As worded, that explanation concerns the identity of the developer, and for Backdrop the developer named on the listing is BasaltLabs. Backdrop itself is an open gallery of animated backgrounds for Claude Desktop, which move behind the chat in the Code tab.